**New to evals here. What evidence do I need before approving a lower effort setting for our Claude app?**

You need aggregate non-inferiority over multiple eval runs. In plain terms, run the eval several times and show that overall quality at the lower effort is not worse than at your current setting.

Never base the decision on per-case reads, such as checking whether particular test cases still pass. At lowered Claude effort, failures move between runs, because shallower thinking fails wherever the margin is thin. A case that passes today may fail on the next run and vice versa, so individual outcomes can mislead you toward approving a bad cut or rejecting a good one.